`user.updated` is the Zoom WebSocket event for changed user details, and its example in the Zoom plugin's WebSockets event reference (the plugin is a partner-built Claude plugin) has two objects in the payload. `payload.object` holds the user's current values, while `payload.old_object` holds the previous value of the field that changed.

```json
{
  "event": "user.updated",
  "payload": {
    "account_id": "abcD3ojkdbjfg",
    "object": {
      "id": "user789",
      "first_name": "Jane",
      "last_name": "Smith-Jones"
    },
    "old_object": {
      "last_name": "Smith"
    }
  }
}
```